**Why Claude ignores what the description says**

A grant writer named Oona created a Claude project called "Riverside Library Grant" and wrote a careful description: audience, deadline, preferred tone. In her first chat there, Claude's reply reflected none of it, and she wondered whether something had failed to save.

Nothing failed. The name and description entered when creating a project are details that Claude cannot access.

Two other places in the project do reach Claude. For guidance on behavior and tone, Oona clicks "Set project instructions," writes what she wants and clicks "Save instructions"; those instructions apply to all chats in the project. For background such as the deadline and audience, she uses the "+" button in the project knowledge base, on the right side of the project's main page, to upload a document or text file that Claude then uses as context.